**A fold that scores close, or worse on a few tasks**

The single-agent-loop-kit from Anthropic says to read the traces when a fold (a subagent turned into a skill and tools in the main agent) scores close or worse on a few tasks. It names four usual causes: a skill description that does not trigger, a rule that was dropped, a tool that returns too little, or the main agent answering a neighbour's question with a tool it just gained. `/claude-api hillclimb` can iterate on the skill and tool descriptions against the eval. If the person agrees to the recommended fix, it is made and rerun as the next variant.